A C# transcript viewer for a translation bureau checks whether an event is a message from the Claude agent before rendering it. The check compared against an enum member, and it no longer compiles on the new SDK.

C# SDK v13 (Claude API version `2026-10-21`) removed the single-member enums behind required one-value properties, including the beta `BetaManagedAgentsAgentMessageEventType`. Such a `Type` is now a `JsonElement`, so read its string and compare that:

```csharp
// Before (v12)
if (message.Type.Value() == BetaManagedAgentsAgentMessageEventType.AgentMessage) { }

// After (v13)
if (message.Type.GetString() == "agent.message") { }
```

Code that works out which variant a union holds needs no rewrite. The union's `TryPick*`, `Switch`, and `Match` methods are unchanged in v13 and remain the way to tell variants apart.